**`PendingRequest.result()` in the SEP-1686 pseudocode**

`PendingRequest.result()` appears in non-normative TypeScript-style pseudocode (v1 SDKs) in SEP-1686, the Model Context Protocol (MCP) tasks proposal created 2025-10-20 and kept as a historical record. With no `onTaskStatus` listener or no task ID, it just blocks for the direct result. Otherwise `Promise.any` returns whichever succeeds first: the direct result, or task polling that begins after a `notifications/tasks/created` notification for the task ID.

```typescript
if (!onTaskStatus || !this.taskId) {
  return await result;
}

return Promise.any([
  result,
  (async () => {
    await this.protocol.waitForTask(this.taskId);
    return await taskHandler(this.taskId);
  })(),
]);
```